An Update Plugin request in curl sends `served_version_id` to the Plugin's path in the Plugins API for Claude Enterprise organizations. The call makes the named version the one served to members of the organization and pins it, which cannot currently be undone. It needs an Admin API key with the `write:plugins` scope and works on organization-owned Plugins.

```bash
curl https://api.anthropic.com/v1/organizations/plugins/$PLUGIN_ID \
    -H 'Content-Type: application/json' \
    -H 'anthropic-version: 2026-10-21' \
    -H "Authorization: Bearer $ANTHROPIC_API_KEY" \
    -d '{
          "served_version_id": "pluginver_01KaZmQpRsTuVwXyZ2b4c6d8"
        }'
```